# Three ways to reference validate-plugins, and the one that is allowed

A GitHub workflow pulls in an action with a `uses:` line, and the part after the `@` sign is the ref that selects which version of the code runs. For the validate-plugins action in anthropics/claude-plugins-community, a CI check for Claude plugin marketplace repositories, the RELEASING.md file accepts only one kind of ref.

```yaml
# Correct
- uses: anthropics/claude-plugins-community/.github/actions/validate-plugins@2b3c4d5e6f7a8b9c0d1e2f3a4b5c6d7e8f9a0b1c

# Wrong — do not ship this
- uses: anthropics/claude-plugins-community/.github/actions/validate-plugins@main
- uses: anthropics/claude-plugins-community/.github/actions/validate-plugins@v1
```

| Ref after `@` | Kind | Verdict in RELEASING.md |
|---|---|---|
| a full commit SHA | one specific commit | Correct |
| `main` | branch name | Wrong, do not ship |
| `v1` | tag-style version | Wrong, do not ship |

The dividing line is mutability. RELEASING.md says consumers "must pin to a full commit SHA", not `@main` or a tag, and gives the reason: a mutable ref, one that can later point at different code, means anyone who can push to anthropics/claude-plugins-community can run arbitrary code in every consumer's CI.

The ban on tags does not mean the project has none. When maintainers cut a release, they place an annotated tag named `validate-plugins/vX.Y.Z` on the release's merge commit and push it:

```
git tag -a validate-plugins/vX.Y.Z -m "..." <SHA> && git push origin --tags
```

The rule against pinning to a tag makes no exception for these release tags, so a workflow still references the full SHA of the tagged commit.